# An Amazon Bedrock settings file, line by line

This fragment configures a self-hosted Claude Managed Agents server to call Claude through Amazon Bedrock. The values in angle brackets are placeholders.

```yaml
inference:
  provider: bedrock
  region: "<aws-region>"
  api: messages
  list_models: true
  model_id_overrides:
    "<model-id>": "<exact-bedrock-id>"
```

**`region`.** Bedrock doesn't require this line. Delete it, and the server uses the Region that the AWS SDK's default chain finds.

**`api`.** Two Amazon Bedrock APIs can carry the calls. The default is `invoke_model`. This file picks `messages`, which is the Claude in Amazon Bedrock (`bedrock-mantle`) endpoint. The choice affects permissions: the server's AWS role needs `bedrock-mantle:CreateInference` in place of `bedrock:InvokeModel` and `bedrock:InvokeModelWithResponseStream`. The environment variable is `CMA_INFERENCE__API`.

**`list_models`.** The value `true` repeats the default. It has the server read Amazon Bedrock's lists of Claude models, which lets agents use a model that came out after the installed server release. The setting is for `bedrock` only, and its variable is `CMA_INFERENCE__LIST_MODELS`.

**`model_id_overrides`.** Use an entry when one particular model needs an exact ID on the provider's side. The same map is available with `vertex` and with `foundry`, where the mapped ID is a deployment name.

**The line that isn't there.** The file doesn't set `inference.model_id_prefix` (`CMA_INFERENCE__MODEL_ID_PREFIX`), the `bedrock`-only text that goes in front of each model ID. Its default follows the API: `us.anthropic.` normally, and `anthropic.` under `inference.api: messages`. This server therefore prepends `anthropic.`.

No AWS credential appears in the fragment, because the server takes credentials from environment variables or from the identity that the cloud attaches to the host.